Claude Sonnet 5.6 and Claude Haiku 5.5 fill two different roles in the Claude API model lineup. Sonnet 5.6, whose model ID is `claude-sonnet-5-6`, serves tasks that need both speed and intelligence. Haiku 5.5, whose model ID is `claude-haiku-5-5`, serves fast, cost-effective tasks. Either ID goes in the `model` field of a Messages API request.